**Q: Does the Spring AI Brave MCP chatbot have to be started through Maven, or can I run a jar?**

Either works for the Java `brave-chatbot` example, a Model Context Protocol (MCP) client built on Spring AI. To use the jar, build the project first and then launch it with Java:

```bash
./mvnw clean install
java -jar ./target/ai-mcp-brave-chatbot-0.0.1-SNAPSHOT.jar
```

The Maven route uses this command instead:

```bash
./mvnw spring-boot:run
```

Both options start an interactive chat session on the command line where you ask questions. The chatbot calls Brave Search when it needs information from the internet. Export `ANTHROPIC_API_KEY` and `BRAVE_API_KEY` before you start it.